The NCR contract (`shared/contracts/ncr.md`) in the claude-for-manufacturing plugin, part of the GitHub repository anthropics/claude-plugins-official, defines the nonconformance report that the `ncr-writeup` skill emits and the `root-cause-capa` skill consumes. It includes an abbreviated worked example written in YAML at contract version 4. That example holds one measurement, containment entries for all five locations, and a recurrence. Its site, people, customer and part numbers are made-up sample data. It begins:

```yaml
contract_version: 4
ncr_ref: NCR-2026-0418
site: Fairview
part_number: PN-4471-B
```